About one hour is all the life an enrollment link to Anthropic's Verification Portal has, counted from when your platform creates it for a user profile. A button in your product that requests the link on click suits that limit, because the end customer receives it right when they want it. A link prepared ahead of time and placed in an email doesn't. The precise time the link stops working is in the response's `expires_at` field.